**Q: Archive a federation rule in the Claude API: which call?**

Send **POST** to the rule's path with `/archive` appended:

```
POST /v1/organizations/federation_rules/{federation_rule_id}/archive
```

The `{federation_rule_id}` placeholder is the ID of the federation rule you are archiving. Note that the method is POST, not DELETE. The request has to carry an OAuth access token with the `org:admin` scope, which you can get by running `ant auth login --scope org:admin` or from a workload identity federation rule. An Admin API key is not accepted for archiving, the same as for the other federation rule endpoints in the Claude API.